An agent built on the Claude API that runs for many turns collects tool outputs it no longer needs, such as the text of pages it read long ago, along with old thinking blocks. A developer who wants that outdated material cleared away, while the shape of the conversation remains intact, can use context editing, which is currently in beta.